A developer porting a recipe-suggestion service from Python to Go goes looking for the equivalents of `NotFoundError` and `RateLimitError`. In the Python version, each kind of failed Claude API call had its own `except` clause, and she expects to rebuild that list one class at a time.

The Claude API Go SDK is organized differently. It returns one error type, `*anthropic.Error`, for every non-2xx HTTP response, meaning any response whose status is outside the success range. A 404, a 429 and a 500 all arrive as that same type, with no separate class per status. The distinction she needs lives in the `StatusCode` field:

```go
var apierr *anthropic.Error
if errors.As(err, &apierr) {
    switch apierr.StatusCode {
    case 404:
        // bad model ID / resource
    case 429:
        // back off and retry
    }
}
```

Her list of `except` clauses becomes one unwrap followed by a switch.